The `actor_sub` claim, together with `actor_iss`, can name the caller that created the session in the agent identity token of a tool call. This applies to self-hosted Claude Managed Agents servers that use single sign-on. The agent identity token is the short-lived JWT that the server signs and sends to an MCP server or gateway. A receiver should not read `actor_sub` as the caller's approval of the call, because the model chooses each call.